**Matching a run to its cron slot**

A Managed Agents deployment on a cron schedule (beta feature of the Claude API) never has two runs recorded for the same matched instant. That instant is evaluated in the deployment's configured timezone but reported in UTC, and it reflects the cron match itself, with no jitter added yet. In the output of `GET /v1/deployment_runs`, it is the `scheduled_at` date-time inside `trigger_context`, and the combination (`deployment_id`, `scheduled_at`) corresponds to one run at most.